The seating-chart service at a concert venue has no public address, and the developer of a box-office assistant needs the agent's scripts to call it. He asks whether this justifies running the tools in-house.

It matches one of the three cases that a self-hosted sandbox in Claude Managed Agents (beta) is meant for:

1. Working on data that can't leave your network.
2. Reaching internal services that aren't publicly routable.
3. Running tools on hosts that you configure, log, and audit under your organization's own compliance and audit controls.

His is the second. A worker, the program he runs to execute tool calls, runs the bash and file tools and any custom tools inside the venue's network. One limit applies in all three cases: whatever a tool returns to the model, such as a list of free seats, still reaches the Managed Agents service, which Anthropic operates.